**Q: Need base token prices for the newest Claude models for a budget spreadsheet. Input and output, please.**

Claude API prices are quoted per MTok, meaning per million tokens. The base rates for the four latest models are:

| Model | Input per MTok | Output per MTok |
| :-- | :-- | :-- |
| Claude Fable 5.2 | $8 | $40 |
| Claude Opus 5.6 | $4 | $20 |
| Claude Sonnet 5.6 | $2 | $10 |
| Claude Haiku 5.5 | From $0.10 | From $0.50 |

The Claude Haiku 5.5 figures are "from" prices, so enter them as starting points rather than flat rates. As a worked row for your sheet, one million input tokens plus one million output tokens on Claude Opus 5.6 costs $24 at base price, and the same volume on Claude Sonnet 5.6 costs $12.